Acceptance of the EFS terms is part of organization setup for a platform whose customers apply directly to Anthropic for Enterprise Frontier Safeguards (EFS) on Claude Platform. The requirement holds regardless of what the platform agreed to before. An earlier acceptance of the zero data retention (ZDR) terms doesn't replace it, so a platform that has accepted the ZDR terms still accepts the EFS terms.